**Four items in every vertical plugin**

Four items make up each per-vertical bundle in anthropics/financial-services: a `.claude-plugin/plugin.json` file, a `commands/` folder, a `skills/` folder and a `.mcp.json` file. Between them they carry the plugin's metadata, its slash commands, its skill sources and its MCP (Model Context Protocol) setup for one financial-services vertical. The path where this layout repeats, once for each vertical, is `plugins/vertical-plugins/<vertical>/`.